A food truck operator's report shows costs climbing faster than sales, and his next thought is whether he'll have enough in the bank next month. He doesn't want a menu of ten options.

After a run, the report-builder skill in Anthropic's Small Business plugin tells Claude to say in one line that the report ran and the definition is saved. Then it offers the single most relevant next step, with at most two others, three offers in total. An offer the owner declined earlier in the session is never repeated.

The skill names three follow-ups. `/report-pack` wraps the report in context on a cadence. `business-pulse` gives the picture of the business around the numbers. `cash-flow-snapshot` applies when the report raised a cash question, which is the truck operator's situation.